Two routes lead to a message thread (beta), in which the Claude Messages API briefly stores a conversation and accepts only the new messages on each turn. On the manual route, the application puts a `thread` field and the `message-threads-2026-08-12` header on every request and sends `"thread": {"type": "create"}` first. On the recommended route, the SDK attaches that header and opens the thread when the first turn goes out. That route is the thread helper, `client.beta.messages.thread(...)`, available from Python SDK 2.2.0 and TypeScript SDK 1.2.0.